**Same file name, different outputs**

Nothing guarantees that the outputs of a self-hosted Claude Managed Agents session have distinct names, so a client of the preview Files API should save each one under its file ID. This Python SDK loop does that and prints the original name beside the ID. Here `betas` holds `managed-agents-2026-04-01` and `self-hosted-files-2026-12-09`, and the write is done by `stream_to_file`:

```python
for file in client.beta.files.list(scope_id=session_id, betas=betas):
    if file.downloadable:
        with client.beta.files.with_streaming_response.download(
            file.id, betas=betas
        ) as content:
            content.stream_to_file(file.id)
        print(f"Saved {file.filename} as {file.id}")
```